**I computed small cases by brute force and the values match a formula with a square root term better than a linear one. That should mean the best construction uses blocks of size about √n, shouldn't it?**

That matches the rule in the math-olympiad skill's "Construction Patterns" reference, in the GitHub repository anthropics/claude-plugins-official. It says that if brute-forcing n = 2..8 gives a sequence fitting `an + b√n + c` better than `an + b`, the optimal structure has √n-sized blocks. The skill's next step is to look for a construction parameterized by k in which the choice k = √n balances two competing costs. Its example of such a trade-off is k things, each of size n/k; at k = √n the number of things and the size of each are both √n.